The developer's application is the intermediary in every integration of Claude's computer use tool (`computer_toolset_20260801`), because Claude never connects to the computing environment itself. The application has four duties:

1. Receive Claude's tool use requests.
2. Translate them into actions in its own environment.
3. Capture the results, such as screenshots and command outputs.
4. Return those results to Claude.

On the Messages API, the requests arrive as `tool_use` blocks carrying `"toolset_name": "computer"`, and the results go back as `tool_result` blocks in a `user` message.